Four things can stand between an administrator's choice and the setting that takes effect in an organization: dependencies between features, defaults tied to the organization's type, rules about which features are available, and regulatory restrictions such as HIPAA. A developer who wants the outcome after all four are resolved needs the enforced state, not the configured one. Anthropic's Compliance API supplies it for a single organization under your parent organization through the endpoint named Get effective organization settings.